**I'm new to MCP. If the server cuts the stream on purpose, how does the client tell that apart from the network dropping?**

It doesn't make that distinction. Under SEP-1699, the Model Context Protocol (MCP) proposal created on 2025-10-22 for the Streamable HTTP transport, a client interprets a server's disconnection of a server-sent events (SSE) stream the same way as a network failure, and it attempts to reconnect.

The client is ready for this because the server opened the stream with an event whose `id` the client recorded as `Last-Event-ID`. If the server sent a `retry` field stating how long to wait before reconnecting, the client MUST respect it. SEP-1699 records the design as accepted; the current MCP specification gives the authoritative requirements.